**Bypassing the hook, and the backstop on pull requests**

A contributor to anthropics/financial-services can bypass the `pre-commit` hook for one commit by running `git commit --no-verify`. That hook normally patch-bumps a plugin's `version` so the branch sits exactly one patch ahead of `main`, and the code for the bump is in `scripts/version_bump.py`. The same rule is checked a second time at the pull request stage, where the backstop is a GitHub Action named `version-bump`.